Lists, bold labels and blockquotes in the social studies lesson template each have a matching renderer block type: `bullets`, `labeled` and `callout`, in that order. The `k12-lesson-plan-creation` skill in the GitHub repository anthropics/k12-teacher-skills uses this mapping at its Step 5 — Output, where Claude is to write the lesson plan's sections into the `sections` array of `lesson.json`.